**The Claude Tag prompt for fixing a reported bug**

The fix prompt asks Claude Tag to reproduce a bug described in a Slack thread, fix it, and return a draft pull request linked back to that thread. Paste it where the report lives:

```text
@Claude in acme/data-pipeline, reproduce the bug in this thread, fix it, and open a draft PR. Done means CI is green and the PR links back here.
```

Here `acme/data-pipeline` is an example repository name, so replace it with your own. The channel must have a code connection such as GitHub.